An in-house attorney at an outdoor-gear retailer is marking up two contracts on the same day, one with a long-standing strategic partner and one with a supplier of packing boxes. Sending both the same style of edits feels wrong to her.

The `/review-contract` skill, in the Legal plugin of Anthropic's knowledge-work-plugins repository, agrees. Its best practices for redlines (proposed changes to contract text) tell Claude to adjust tone and approach depending on whether the counterparty is a new vendor, a strategic partner, or a commodity supplier. The same list calls for a brief, professional rationale suitable for sharing with the counterparty's counsel, and for a fallback position on YELLOW items, the clauses outside standard but within a negotiable range, in case the primary ask is rejected. It also says to mark must-haves versus nice-to-haves, since not all redlines are equal. Qualified legal professionals should review the results, which are not legal advice.